On Monday, a customer success manager opens a fresh conversation and asks whether Friday's export went through, and why one particular person didn't make it. The run wasn't started in this chat, but the contact-actions skill in the Common Room plugin has a path for questions like "did that go through" and "why did [contact] fail".

Claude reads `commonroom_list_action_logs`, the log of action outcomes, in one of three ways: by `contactId`, by `mine`, or by `workflowId`. When the manager knows only a workflow's name, Claude finds its ID with `commonroom_list_workflows`. The summary follows the same format used after a live run, with counts of succeeded, failed and pending contacts and a table of failure reasons and fixes, limited to the reasons the log shows.